An IT lead at a game studio wants to know which Claude Code add-ons are switched on today across eighty workstations. She tried adding up installation records, but monitoring began only last month, and anything installed earlier is missing from the total.

For an inventory she needs `claude_code.plugin_loaded`. Claude Code logs this OpenTelemetry event once for each enabled plugin at session start, so a plugin installed long ago still shows up whenever a session begins with it enabled. The event she was counting, `claude_code.plugin_installed`, records only the install action. The two complement each other: one shows what was added, and the other shows what is active across the fleet.

She enables both with `CLAUDE_CODE_ENABLE_TELEMETRY=1` and a logs exporter such as `OTEL_LOGS_EXPORTER=otlp`. One caveat applies: in sessions started with `--safe-mode`, `plugin_loaded` also fires for plugins that don't load.